An independent researcher hunting bug bounties and a company team securing its own infrastructure fall under the same category when they use Claude through the Cyber Verification Program (CVP). So does someone handling a coordinated disclosure on their own account, provided they stay within the program's rules and aren't acting for a client. CVP calls this category internal use, and any approved tier includes it. The dividing question for bounty and disclosure work is whether it is done independently or for a client.